**Can I set Claude Code's dialog timeout to 30 minutes? Or turn it off?**

Turning it off works, but 30 minutes is not one of the choices for the key. `dialogExpiry`, the deadline for dialogs forwarded to a remote client and for held cross-session message approvals, takes one of four strings: `"60s"`, `"5m"`, `"10m"`, or `"never"`. The last one disables the deadline. With nothing set, you get `"5m"`.

```json
{
  "dialogExpiry": "never"
}
```

The key belongs in user settings (`~/.claude/settings.json`) or in managed settings that your organization deploys, and it needs Claude Code v2.1.224 or later. For a single session, the environment variable `CLAUDE_CODE_USER_DIALOG_TIMEOUT_MS` wins over whatever the key says.